A developer likes tidy scripts, so her setup helper for an aquarium-care agent has one function that produces a random hex string for every secret the local server needs.

One of those secrets is made differently. In self-hosted Claude Managed Agents, `CMA_STORE__CREDENTIALS_ENCRYPTION_KEY` is the key that encrypts the server's stored secrets, and the Docker Compose setup generates it with `openssl rand -base64 32`. The database password and the server API key that applications send use `openssl rand -hex 32`. The three generated lines of the heredoc that writes `.env` show the contrast:

```bash
CMA_PG_PASSWORD=$(openssl rand -hex 32)
CMA_SERVER__API_KEY=$(openssl rand -hex 32)
CMA_STORE__CREDENTIALS_ENCRYPTION_KEY=$(openssl rand -base64 32)
```

She changes her helper to use `-base64` for the encryption key, and has it keep an existing `.env` from an earlier run instead of generating new values.